A crossword construction app registers each of its Claude tools through one helper function, and that helper rejects any tool that arrives without a description of its inputs. The developer now wants Claude to edit word-list files and wonders what to pass in.

The helper needs an exception. Anthropic's text editor tool, which lets Claude view and modify text files, is schema-less. Other tools require the developer to supply an input schema, but this tool's schema is built into Claude's model, so there is nothing to write. The built-in schema also can't be modified, which rules out renaming or adding parameters to suit the app.

For Claude 4 and later models, a type and a name are enough in the Python SDK's Messages API call:

```python
tools=[{"type": "text_editor_20250728", "name": "str_replace_based_edit_tool"}]
```

The app still implements the file operations itself.